Ravi administers one division's Claude Enterprise organization. Curious how a sister division arranges its Plugins, he puts that division's ID into his usual listing request, made with his `read:plugins` Admin API key, and gets a 404.

That is the defined behavior of `organization_id` on List Plugin Marketplaces (`GET /v1/organizations/plugin_marketplaces`), the Claude API endpoint that lists the marketplaces Plugins live in. Only a `read:org_audit` or `read:compliance_org_data` key created for all of a parent organization's linked organizations can name a child organization there. Any other key may pass only its own organization's ID, and another organization returns a 404. Ravi can send his own division's ID, but reading the sister division takes one of those parent-wide keys.

A separate rule covers keys with no organization of their own: they must always pass `organization_id`. The Plugins API serves Claude Enterprise organizations only, excluding those with HIPAA readiness enabled.